**Q: My teammate says "the workflow failed" and "the run failed" as if they mean the same thing in Claude Managed Agents. Do they?**

They name different things. In Claude Managed Agents (beta), a workflow is code: a program that an agent writes so that it can run many agents and combine what they return. A workflow run is one execution of that program. The workflow is what the agent wrote, and the run is that workflow being carried out. A third term, dynamic workflows, names the feature itself, which lets an agent write workflows and start runs. If your teammate means that an execution went wrong, "the run failed" is the precise phrase.